`events/poll` in the MCP Inspector CLI performs one poll of an MCP server's events. It prints the events, the `cursor` to pass back next time, `hasMore` (poll again now) and `nextPollMs` (when to poll next). The event type goes in `--event-name`, its arguments in `--event-arg`, and the previous cursor in `--cursor`. As part of the Events extension (protocol 2026-07-28 and later), it needs a modern connection.

```bash
mcp-inspector --cli https://example.com/mcp --protocol-era modern \
  --method events/poll --event-name deploy.completed \
  --event-arg region=us-west1 --cursor "$CURSOR"
```